**A tutorial told me to `export` my Claude API key. That's a one-time, permanent setting, correct?**

It lasts only for the shell session where you run it. The command is:

```bash
export ANTHROPIC_API_KEY="sk-ant-..."
```

Within that session the key is available as an environment variable, and both the Anthropic SDK and the `ant` command-line tool read `ANTHROPIC_API_KEY` automatically. A new shell won't have it from this command. Having the key set in every new shell takes separate setup, and so does setting it on Windows. For a quick first request, run the `export` and your program or cURL command in the same terminal session.